**Browser host isolation for the Claude SDK browser toolset**

Browser host isolation is the setup for the machine that runs the browser behind the beta browser toolset in the Claude Python and TypeScript SDKs. Each session gets a dedicated, minimal-privilege container or VM. Inside it, the browser runs as a non-root user, on a read-only root filesystem where the browser allows that. The only host mounts are the upload and download directories you configured, if any. The environment holds no credentials, the browser profile starts fresh, and no filesystem is shared with other tools that Claude can call.